**Merging two producers' source lists for a podcast researcher**

Two producers each kept a list of favorite sources for a history podcast. Joined together, the lists feed a research agent, and several sites now appear twice.

Claude Managed Agents (beta header `managed-agents-2026-04-01`) sets limits on every `allowed_domains` or `blocked_domains` list for `web_search` and `web_fetch`. A list holds between 1 and 64 domains. Each domain is 1 to 255 characters long. No domain may be repeated within a list, although `www.example.com` and `example.com` are treated as two different domains and may both appear. A request that breaks one of these rules is rejected.

Removing repeats and checking the size in Python before calling `client.beta.agents.create` avoids that:

```python
first = ["arxiv.org", "example.com"]
second = ["example.com", "www.example.com"]

domains = list(dict.fromkeys(first + second))
assert 1 <= len(domains) <= 64
assert all(1 <= len(d) <= 255 for d in domains)

config = {"name": "web_search", "allowed_domains": domains}
```